A systems administrator at an engineering consultancy has decided which teams will get a new Claude product. He assumes that the configuration he finished months ago in Claude Enterprise already covers it, and he is about to close the ticket.

One check is missing. "What does it carry?" is the second of three questions re-run for every new product in Claude Enterprise. It asks whether the product brings settings or connectors of its own, in which case the earlier decisions about settings and connectors are re-run for it, or whether it will require more specific grants.

Claude Tag, which lets teams work with Claude inside Slack and is in beta on the Team and Enterprise plans, shows why the question matters. It is channel-scoped and inherits little from the per-member setup, so it is configured fresh for the channels that get it.